**My plan: let every background job finish, then compact the conversation on demand. Sound?**

It will fail. On the Claude Messages API, compaction on demand (the `compaction` parameter) isn't available with async tools, and the check looks at the contents of `messages`. If they include a running result (a `tool_result` with `status: "running"`) or a late result (a later `tool_result` for the same call), a request that sets `compaction` returns a 400 error. Finishing the jobs doesn't lift the restriction, because those blocks are still in the history after every call has ended.

Use compaction at a token threshold for such a conversation. That is the `compact_20260112` edit, a separate mechanism from the `compaction` parameter, and it's supported with async tools.